**Exercise: complete the membership calls for a Claude Enterprise group**

*Setup.* You administer a Claude Enterprise (claude.ai) organization with the Python SDK and an Enterprise Admin API key that has the `write:rbac_groups` scope. A contractor, `user_01AbCdEfGhIjKlMnOpQrSt`, already belongs to the organization. They must join the group `rbac_group_01UvWxYzAbCdEfGhIjKlMn` for a project and leave it afterwards. The group's `source_type` is `"direct"`, so the API may modify it.

*Tasks.*
1. Write the call that adds the contractor.
2. Write the call that removes them.
3. State what each call returns.
4. Predict the result of running the removal twice.

*Answers.*

```python
import anthropic

client = anthropic.Anthropic()
group_id = "rbac_group_01UvWxYzAbCdEfGhIjKlMn"
user_id = "user_01AbCdEfGhIjKlMnOpQrSt"

# 1
member = client.beta.organization.rbac_groups.members.add(group_id, user_id=user_id)

# 2
removed_member = client.beta.organization.rbac_groups.members.remove(
    user_id, rbac_group_id=group_id
)
```

The arguments swap roles between the two methods. `add` takes the group ID positionally and `user_id` as a keyword, whereas `remove` takes the user ID positionally and `rbac_group_id` as a keyword.

For task 3, the first call is `POST /v1/organizations/rbac_groups/{rbac_group_id}/members` and yields an `rbac_group_member` object. The second is `DELETE /v1/organizations/rbac_groups/{rbac_group_id}/members/{user_id}` and yields `type: "rbac_group_member_deleted"` with `rbac_group_id` and `user_id`. The contractor is still a member of the organization after the removal.

For task 4, the second removal returns 404, since the user is no longer in the group.

*Variation.* Had the group been provisioned by the identity provider (`source_type: "scim"`), both calls would return 400, because its membership is managed in the identity provider.